Confidence intervals computed over repeated eval runs can leave out an entire noise source. This happens when a Claude-powered app's prompt stochastically builds something, such as a memory store, and all the repeated runs (reps) for a variant read one copy of it. What the intervals capture is rescoring noise on that copy. How much a fresh build would differ was drawn just once for the variant and stays hidden from every gate in the hillclimb. The cause is building the artifact only once per variant.